**Claude Tag's service accounts**

Claude Tag's service accounts are the identity Claude uses when it works in Slack channels and in group DMs that include it. There, Claude acts as itself and not as any particular user. An organization Owner provisions the identity, which gives Claude its own account in each system it works in: the Claude app in Slack, the Claude GitHub App on GitHub, and a service account in every other connected tool.